When the matrix in an AnnData object is in a format that is incompatible with scvi-tools, a one-line conversion can solve the problem. Anthropic's Bio-Research plugin gives that line in its scvi-tools data preparation reference, replacing `adata.X` with the output of its `toarray()` method:

```python
adata.X = adata.X.toarray()
```

The reference lists this as the solution to what it calls sparse matrix errors.